Arca FDA, Trials & PubMed is a plugin listed in the Claude marketplace at claude.com/marketplace/plugins/arca-life-sciences. Its listing describes it as free biomedical research and regulatory intelligence. The material it covers includes FDA guidance, warning letters, drug labels, device approvals and scientific literature. Results come with citations to the original sources, so a user can trace a finding back to the record it came from.